**We're still on a trial of our plan, so Claude Code Review must be capped automatically, right?**

No. Claude Code Review doesn't come with a monthly spend limit of its own, and being on a trial of your plan doesn't change that. The limit exists only after someone sets it.

To create one, open claude.ai/admin-settings/usage and configure the limit for the Claude Code Review service. That limit covers the whole organization. Without it, your organization's overall monthly spend limit for usage credits and its usage credits balance can still cause reviews to be skipped when they run out, but neither one is a cap dedicated to Code Review.